A backend developer asks Claude Code, running on a self-hosted runner, to query the company's inventory service. He wants to know what happens to the request on the way, so he can debug failures.

The request passes through the self-hosted Agent Proxy (public beta, needs Claude Tag), which runs in the company's network, in four steps:

1. The proxy decrypts the request with its interception certificate authority (CA), which sessions trust.
2. A request hook, if one is installed, can block or answer the request first.
3. The proxy sends Anthropic a check describing the request, and Anthropic answers what the proxy should do.
4. For an allowed request, the proxy adds the host's credential, if one is set up, and forwards the request from the company's network.

Connections to the Anthropic API and GitHub traffic with Anthropic-managed git skip some of these steps.